**900px maximum width for Claude for Manufacturing pages**

HTML artifacts built in the Claude for Manufacturing house style are at most `900px` wide. Their content runs top to bottom in a flex column, with `1.25rem` between items, automatic side margins (`margin: 0 auto`) and padding of `2rem 1.5rem`. All of these values belong to one CSS class in the plugin's shared style guide, `.page`:

```css
.page {
  display: flex;
  flex-direction: column;
  gap: 1.25rem;
  max-width: 900px;
  margin: 0 auto;
  padding: 2rem 1.5rem;
}
```